A Claude user who no longer wants the daily-time nudge clears the dropdowns that held the chosen amount, which removes the break reminder. Freeing one day of the week from its reserved window takes a click on that day, which deselects it and drops its quiet hours. Both actions happen at Settings > Wellbeing (the older layout uses Settings > Time and focus). These beta controls are available on Free, Pro, Max, and Ultra.